`3p` is the value of Claude Desktop's `deploymentMode` key (since version 4.16336.0) that keeps the app on the connection named in the configuration, with no Claude.ai sign-in. It depends on a connection being there: when the configuration names none, Claude.ai sign-in opens. Blocking Claude.ai sign-in therefore requires naming a connection. Claude Desktop treats a misspelled `deploymentMode` value as `3p`.